**Scheduled seat changes on a Claude Team plan**

A scheduled seat change on a Claude Team plan is one that waits for the next renewal, such as a reduction in seats or a move from Premium to Standard. Only one can be pending at a time. Three actions replace the pending change: submitting a new one, adding seats, and accepting a new invite.